The systems lead at a regional newspaper has decided against an integration that a few reporters want in Claude. The paper has standardized on a different tool, so she would also like the asks to stop arriving.

The Deny Connector Request endpoint, in the beta Connector Requests API on the Claude platform, handles both wishes. A Connector Request is the organization's record of members asking for one directory connector, and this call denies it:

```
POST /v1/organizations/connector_requests/{directory_connector_id}/deny
```

Every member waiting on that directory connector is denied. With `block`, the connector is also blocked, so that members can no longer ask for it. Since her decision is meant to last, she uses `block`. An administrator who only wants to turn down the people currently waiting can deny without it.